`insufficient_scope` is the error with which an MCP server requests values listed in `allowed_step_up_scopes`, a field of an `agent_identity.wag.authorization_servers` entry in self-hosted Claude Managed Agents. The listed values reach beyond the scope of the workload authorization grant credential. Listing them carries a risk: if the OAuth authorization server allows it, any MCP server under the entry can add them to any agent's token, and no person approves the change.